When no permission mode had been configured, Claude Code 2.1.283 picked a new starting mode for two groups of interactive sessions: those running on third-party providers and those with telemetry turned off. Both groups were switched to begin in auto mode. Anyone who wants such a session to open in a different mode can set `permissions.defaultMode`, which continues to take precedence.